**Beyond the obvious cases, are there any odd ways a former name slips into a Claude Tag Bundle's repository list?**

Two. Both assume something else has taken the name and you're allowed to add it.

First, a double rename. A Bundle stores each repository's name as of the last change to its list. If `acme/web` becomes `acme/site` and then `acme/portal` with no update to that stored name in between, the API accepts the middle name, `acme/site`.

Second, a wildcard. An `owner/*` entry is accepted when another connected GitHub organization took the former name.

Either way, the Claude Tag API (beta, Claude Enterprise only) grants access to the name's new holder and removes the renamed repository or organization if you left it out.